Long-context work used to call for engineering effort, lossy summarization, and context clearing. Anthropic said those measures are no longer needed and that the full conversation stays intact. By its account, a whole codebase, contracts running to thousands of pages, or a long-running agent's complete trace (its tool calls, observations, and intermediate reasoning) can be loaded and used directly. What makes this possible, Anthropic said, is the 1M context window that became generally available for Claude Opus 4.6 and Sonnet 4.6.